**Lifecycle rules in the EFS setup file**

The lifecycle rules in the setup file for customer-owned storage expire Transcripts, Safety Case files, and your team's review responses. Each kind of file expires after the number of days set for it. The setup file comes from the **Connect storage** dialog in the Claude Console. This behavior applies on Claude Platform to a bucket in your own cloud account used with Enterprise Frontier Safeguards (EFS), which is in beta.